**Is there still an `OrHash` for messages under Sorbet?**

*Our methods accept either an SDK object or a hash, and we leaned on `MessageParam::OrHash` for that.*

It is gone from the union but available per role. In Ruby SDK v2, for Claude API version `2026-10-21`, `MessageParam::OrHash` was removed, and each of the three role classes (`UserMessageParam`, `AssistantMessageParam`, `SystemMessageParam`) has an `OrHash` of its own. When a signature should cover all three classes, use `Anthropic::MessageParam::Variants`, or `BetaMessageParam::Variants` for beta messages. Don't fall back on plain `Anthropic::MessageParam` as the type, because under Sorbet it no longer accepts an instance.